A team using Claude Mythos Preview, Claude 4.6 or a later model cannot shape a response by writing the start of the `Assistant` turn, since that technique, prefilling, is not supported there. Format control has to come from elsewhere in the Claude API request. The team can describe the required format through system prompt instructions, or, provided the chosen model supports the feature, use structured outputs.